Device, browser and network problems can be caught early if they are checked before a user enters a join or start flow. For Zoom integrations, the tool recommended for that check is Zoom's Probe SDK. This guidance comes from a use case titled "Probe SDK Preflight Readiness Gate", which ships with the partner-built Zoom plugin for Claude found in Anthropic's knowledge-work-plugins repository on GitHub.